**Q: We're wrapping a big API, but our users mostly hit the same handful of calls. Do we have to put everything behind a search step, or can we mix approaches?**

You can mix them. The `build-mcp-server` skill, in the mcp-server-dev plugin, describes a hybrid tool design for MCP servers: promote the 3–5 most-used actions to dedicated tools and keep the long tail behind search/execute.

That combines its two base patterns. One gives each action its own tool with its own description and schema. The other exposes only `search_actions`, which finds matching actions from a natural-language intent, and `execute_action`, which runs one by ID. In the hybrid, your few frequent calls get the first treatment and the remaining endpoints get the second.